# Troubleshooting work items in Claude API self-hosted environments

These entries concern the `BetaSelfHostedWork` object, the beta Claude API resource for a unit of work that an environment worker executes in a self-hosted sandbox.

**The `secret` field is null.** This is expected in most responses. `secret` holds the credential payload that the environment worker uses to execute the work item. It may be populated when polling for work, and it is null on every other retrieval path. Even for polling the guarantee is only "may", so treat the field as nullable there too.

**The item has disappeared from the queue.** Check whether it was acknowledged. The Acknowledge Work endpoint takes an item off the queue and transitions it from `queued` to `starting`. The pre-built environment worker in the SDKs and CLI makes this call automatically, so it can happen without any request in your own code.

**It is unclear when a sandbox got the item.** Read `acknowledged_at`. This field is an RFC 3339 timestamp for the moment the work item was acknowledged and assigned to a self-hosted sandbox. Its type is string or null, so code that parses it as a date has to handle a missing value.

**A status display shows an unhandled value.** Compare the display's cases with the full list for `state`. Five values exist: `"queued"`, `"starting"`, `"active"`, `"stopping"` and `"stopped"`. A mapping that covers only waiting, running and finished work overlooks `"starting"` and `"stopping"`.